**Q: What format does the cost log entry for the gap inventory step take?**

Anthropic's Claude Code Migration Kit has Claude append one timestamped line for the step to `migration/cost-log.tsv`. If the file is absent, Claude creates it with this header:

```
step\ttimestamp\twall_clock_min\ttokens\tsubagents\tmodel
```

The line holds plain tab-separated values with no `key=` prefixes. Real values go in where they are available, and `unknown` goes in where they are not. The gap inventory prompt gives this example of a valid row:

```
3	2026-06-11T14:02Z	21	2035336	35	claude-sonnet-4-6
```

The step number and values vary, but the format doesn't.